**Post-training techniques as a privacy protection for Claude users**

Anthropic's research in post-training techniques helps to minimize the amount of personal data included in Claude's outputs. It is listed among the privacy protections for consumer users, on Claude Free, Pro, Max or Claude Code with those accounts, who allow their chats or coding sessions to help improve Claude. This protection works in addition to the tools that filter or obfuscate sensitive data in the shared material.